**Seeing a skill's context cost and invocation count**

A developer with skills installed in Claude Code may wonder how much context each one takes up and whether Claude actually invokes it. Skills are the `SKILL.md` files that teach Claude workflows. Both figures, context cost and invocation frequency, are reported per installed skill by a command entered during a Claude Code session:

```
/skill-doctor
```